Supersei CRM, the Claude connector for the Supersei sales CRM, covers contact with leads as well as reporting. Through it, Claude can book or move meetings, place a call from the user's CRM number and log the outcome, send a lead a WhatsApp message or an email, and reply in the shared inbox. Claude can also read reports, forecasts and the user's own numbers for the day.